A crane-rental firm is closing one of its depots, along with the Docker Compose host there. A second host serves the same Claude Enterprise MCP tunnel, through which dispatchers ask Claude about equipment availability. The developer wants to cut off the old machine's access without dropping the dispatchers.

This goes smoothly when each install, meaning each cluster's or host's copy of the tunnel stack, has its own connect token. Revoking one token then keeps the other installs connected, which is why one token per install is the best practice.

After stopping the departing install, the developer asks an Owner to find its connect token by name on the tunnel's page and revoke it, along with any setup token that it got. If both hosts share a token, the order changes: keep that token through the removal steps, then replace it on the remaining install.